Seeing **Custom tier** on the Claude Console's **Rate limits** page tells a Claude Platform on AWS customer nothing about where the organization stands, because every organization gets that same badge. What sets the organization's rate limits and its monthly spend cap is its usage tier, one of a series of fixed steps. Paying AWS Marketplace invoices over time builds the history that can move an organization up a step automatically, and both the limits and the cap are higher there.